**`off reason=network_or_provider` in my runner log. Fix?**

Look at what sits between the session and the model. On a Claude Code self-hosted runner (public beta, Team and Enterprise plans), an `off` ending on the `auto mode server check` line means at least one model request missed auto mode's server-side classifier review. For `network_or_provider`, the action depends on your network path:

- **A proxy or gateway is in the path:** have it pass through both the review request and the review results.
- **No proxy or gateway is in the path:** report an issue to confirm whether your provider and region have the review.

The check itself requires Claude Code v2.1.341 or later, on the runner and in the session.